**An unattended session that used to stall on a delete**

Ngozi starts long cleanup tasks in the Claude Code Desktop app before leaving for meetings. She runs them in bypass permissions mode so they can proceed without her, yet she would come back to find the session waiting on a question about a risky deletion.

That question was the dangerous `rm` and `rmdir` prompt, and Claude Code 2.1.309 (October 22, 2026) changed it. In bypass permissions mode in the Desktop app and in VS Code, the command is now denied at once, with a hint to rewrite it. The dangerous deletion does not run, and nobody has to answer a prompt, so an unattended session keeps going. The change was reported for those two surfaces and that mode. Ngozi can confirm her installed version with `claude --version`.